A recipe-sharing community has a Node backend, and its lone maintainer is building an admin sidebar with the Anthropic organization's members, keys and limits. Every example he has collected is in Python, full of underscores and keyword arguments.

Two translation rules carry him to the TypeScript SDK, which includes Claude Platform's Admin API (organization management) in releases from August 26, 2026 on. First, options travel in an object. Second, multi-word sub-resources use camelCase: Python's `api_keys`, `rate_limits`, `service_accounts` and `external_keys` become `apiKeys`, `rateLimits`, `serviceAccounts` and `externalKeys`.

```typescript
for await (const user of client.beta.organization.users.list({ limit: 10 })) {
  // ...
}
```

`for await` fetches additional pages automatically. One caution for the sidebar: service accounts reject API keys and require an `org:admin` OAuth token.